User permissions defined in an organization's data model apply to every query, and imported dashboards and apps can be managed centrally. These two points make up the "Built-in security and content management" capability claimed by Omni Analytics, a Claude-powered AI analytics platform in the Claude Marketplace. The central management covers the dashboards and apps that are imported to Omni.